After the Claude Messages API drops a thinking block or rejects it with a 400 in `error` mode, you may want to know what kind of edit broke the history and where it began. An unpublished response header sometimes offers both hints: `changed_validated` points to the first changed request path, and `pattern` describes the edit's shape. Because it can change or vanish with no notice, detection logic should not rely on it. The header's name is `anthropic-thinking-prefix-mismatch`.